**`monitor_batch` and `process_results` in the Message Batches API tutorial**

`monitor_batch` and `process_results` are two Python helpers in the Claude Cookbook's Message Batches API tutorial, published October 8, 2024. The Message Batches API processes many Messages requests asynchronously. `monitor_batch` polls `client.beta.messages.batches.retrieve(batch_id)` until the batch has ended, and `process_results` iterates over `client.beta.messages.batches.results(batch_id)`. The second helper runs only when the status is `"ended"`. The shortened versions below use the beta namespace of the Anthropic Python SDK, and `complex_batch_id` is the ID of a submitted batch.

```python
import time
import anthropic

client = anthropic.Anthropic()

def monitor_batch(batch_id, polling_interval=5):
    while True:
        batch_update = client.beta.messages.batches.retrieve(batch_id)
        if batch_update.processing_status == "ended":
            return batch_update
        time.sleep(polling_interval)

def process_results(batch_id):
    for result in client.beta.messages.batches.results(batch_id):
        print(f"Result for {result.custom_id}: {result.result.type}")

batch_status = monitor_batch(complex_batch_id)
if batch_status.processing_status == "ended":
    process_results(batch_status.id)
```